**Waiting for an acknowledgment that already came**

After sending its findings on flagged messages, the operations lead at a car-rental chatbot company asks a developer to build something that waits for Anthropic to acknowledge receipt.

The reply to the request already does that. When a respond request to the Safety Cases API (beta, part of the Compliance API) succeeds, the 200 response returns the closed Safety Case with `status.reason.type` set to `responded`. That value confirms that Anthropic has received the response.

```python
client = anthropic.Anthropic(api_key=os.environ["ANTHROPIC_ADMIN_KEY"])

case = client.beta.compliance.review.cases.respond(
    "rvc_01Hq3Zt8KpWv5NcR2yLbXs7D",
    determination="no_violation",
)

print(case.status.reason.type)
```

This Python example prints `responded` on success. The developer stores the returned case and shows that value on the team's dashboard. The case is closed from that point, and the response can't be changed.